When an agent changes a Claude Managed Agents memory store on Amazon Bedrock (beta) by calling a memory tool, the resulting memory version points back to the exact call. The session appears as a `sesn_...` value in `session_id`, the calling agent's thread as a `sthr_...` value in `session_thread_id`, and the `id` of the `agent.tool_use` event as a `sevt_...` value in `tool_use_id`. All three sit in the version's `created_by` object, whose `type` in this case is `session_actor`.